# Questions and answers about `/research-synthesis` in the Design plugin

**How is the skill started?**
The research-synthesis skill, part of Anthropic's Design plugin in the repository anthropics/knowledge-work-plugins, runs as a slash command:

```
/research-synthesis $ARGUMENTS
```

**What should be passed as the argument?**
The skill's argument hint reads "<research data, transcripts, or survey results>".

**Is it the place to find an interview guide?**
No. Interview guides, research methods and analysis frameworks are covered by a separate skill called user-research, and research-synthesis directs readers there.

**Does the report say what to do first?**
Its template contains a numbered Recommendations list with three levels: high priority, medium priority and lower priority. Every recommendation carries a reason, and the high-priority entry also states which findings it rests on.

**Where are gaps and weaknesses recorded?**
Two sections close the report. Questions for Further Research lists what is still unknown. Methodology Notes describes how the research was conducted and flags any limitations or biases.

**Can support tickets be added without pasting them in?**
They can if a user feedback tool is connected, which the skill refers to with the placeholder `~~user feedback`. Under that condition, Claude is instructed to pull support tickets, feature requests and NPS (Net Promoter Score) responses as a supplement to the research data, and to check the themes against actual complaints and requests from users.